**Can I put a spend limit on a single workspace?**

*Claude Models on Google Cloud (Anthropic managed). Want to cap one workspace's spend. Does it work for all of them, Default included?*

It works for all but that one. You can set a spend limit for any workspace except the Default Workspace. Spend limits are set in the Claude Console at `platform.claude.com/spending/spend-limits`, and a limit needs at least one recipient for spend limit emails.

If the traffic you want to cap runs in the Default Workspace, a workspace limit can't cover it there. The other control on offer is **Monthly spend limit**, which restricts spend for your whole organization. A workspace limit also won't contain a team, because IAM roles granted on the Google Cloud project let that team use every workspace in it.